**Q: Checking my understanding of Claude Managed Agents: updating an agent overwrites it in place, and tools get attached with separate calls afterward. Correct?**

Neither holds in the mapping used by the launch-your-agent skill. An agent (name, model, system prompt) is created with this call:

```
POST /v1/agents
```

Agents are versioned, so an update produces a new version. Tools, skills and multiagent setup are all part of that same agent-create call. Tools and their permission policies go in `tools[]`. Skills go in `skills[]`, such as xlsx, docx, pptx, pdf or custom ones. A multiagent setup, meaning a coordinator plus a roster, goes in `multiagent`. The skill keeps these in `agent.json` and adds `multiagent` only when it is earned.